**Q: My understanding is that the litigation-legal plugin's profile only fits in-house defense lawyers. Is that right?**

The practice profile is wider than that. In the litigation-legal plugin of Anthropic's claude-for-legal repository, the practice role can be in-house counsel, outside counsel, solo or clinic. The side setting can be plaintiff, defense or mixed, and it also records posture nuances such as class action defense, regulatory enforcement defense or commercial plaintiff. A separate group, risk calibration, defines what counts as high, medium or low risk on an inbound demand, a subpoena or a new matter, along with your escalation triggers. All three groups can be adjusted through the `/litigation-legal:customize` skill.